An agricultural co-op runs irrigation-planning agents on a self-hosted Claude Managed Agents server. Its developer added the address of the co-op's internal model proxy to the settings file and restarted, yet the proxy's logs show no traffic.

The missing piece is the provider. `inference.provider` defaults to `anthropic`, and the model gateway settings, `inference.gateway.*` and `inference.credentials.*`, apply only when it is `gateway`. A model gateway here is the proxy that receives model calls from the server. Once the provider is `gateway`, four settings are required, and none has a default: `inference.gateway.url`, `inference.gateway.format`, `inference.gateway.model_map`, and `inference.credentials.supplier`.

```yaml
inference:
  provider: gateway
  gateway:
    url: "https://models.coop.example/messages"
    format: anthropic-messages
    model_map:
      "<model-id-agents-name>": "<id-the-gateway-expects>"
  credentials:
    supplier: env
    env:
      var: COOP_PROXY_KEY
```

With Docker Compose, these lines go in `compose.config.yaml`. Run `docker compose restart cma-server`, then check that `docker compose ps cma-server` shows `healthy`.